A reader who sees a risk in a report also needs its impact, what is being done about it and who owns it. For a pending decision, the useful details are why it matters, when it is due and what the author recommends. The columns `| Risk/Issue | Impact | Mitigation | Owner |` and `| Decision | Context | Deadline | Recommended Action |` capture those details under the headings Risks and Issues and Decisions Needed in the template of the status-report skill, which ships in Anthropic's Operations plugin.